**Q: Our agency keeps some laptops pinned to an older Claude Desktop release. I'd like to tidy up Claude for Government by allowing only the newer models and dropping the rest. Any risk?**

Yes. Newer models can require a newer version of Claude Desktop, so they may not work on the pinned devices. A model you remove from a seat tier's **Allowed models** also stops working at once for members of that tier. Those members could lose the model they rely on while the replacement needs an app version they don't have.

For as long as your agency holds devices on an older version, keep allowing the models that the members on those devices use today.